Review of a clinic record belongs before the record is written rather than afterward. On that reasoning, a student logging a client call or email first sees the formatted entry, and Claude is told to ask for confirmation before adding it to the communications log. The instruction is part of `/client-comms-log`, a skill of the legal-clinic plugin for law school clinics in Anthropic's GitHub repository anthropics/claude-for-legal.